**Attaching current priorities to every Claude Code prompt**

Restating sprint priorities in each message is avoidable in Claude Code. A command can print them instead, and its stdout travels into Claude's context together with whatever the user typed:

```
cat ./current-sprint-context.md
```

The same mechanism can pass along recent error logs or test results. Because it runs after submission but before Claude processes the prompt, it can also validate a prompt or block certain kinds of request according to their content. The hook event that provides this timing is UserPromptSubmit.